Error rates at Aisha's online grocery service spike briefly during every release and usually settle down. As the engineer who carries the phone, she wants to be woken only when a problem is real and lasting.

The Interview phase (Phase 2) of the `oncall-setup` skill in Anthropic's oncall-kit repository covers this in its paging criteria block. For each metric worth paging on, the team defines three things: a threshold, a sustain window, and exemptions such as deploy windows and known-noisy periods. Claude suggests values drawn from alert history. The skill's example reads: "this metric's alerts self-resolved under 4% in 11 of 12 cases — suggest paging at sustained >4%/10min". That is only a suggestion. Under the kit's rule 15, the human sets the number, so Aisha's team decides the final values.